The `--admin` flag of `ant auth login`, the sign-in command of the Claude Platform `ant` CLI, adds the `org:admin` scope to the scopes that a sign-in already requests.

```bash
ant auth login --profile admin --admin
```

The flag widens the reach of the sign-in. A usual sign-in works in one workspace, whereas an admin sign-in can make changes across the whole Claude Console organization. Using the scope requires the admin role.